Cache invalidation noise is the stray cost that enters a Claude measurement when effort changes in the middle of the session being costed. On the Messages API, top-level effort shapes the rendered prompt, so a mid-conversation change can invalidate all or part of the prompt cache. The extra billing then lands in the numbers of the effort arm, the effort setting under test. Keeping one effort level from the start of a measured session to its end avoids the contamination.